**Q: I run a small team and keep rewriting the same kinds of paperwork from a blank page. My impression is that Jotform Sign for Claude is pitched at exactly this. Fair?**

Fair, provided the paperwork needs signatures. The Claude marketplace listing for Jotform Sign calls the plugin "perfect for creating contracts, onboarding paperwork, consent forms, and other documents that require signatures," and adds that you can do so "without starting from scratch." It makes a speed claim too: contracts, agreements, forms, and approval documents can be created "in minutes." Both statements are how the listing presents the plugin. The starting point is a natural language prompt describing the document, from which Jotform Sign generates a signable version inside Claude.